Since switching to AWS, a recipe-nutrition labeling job sometimes goes quiet in the middle of a run. No error appears, and the event-reading loop, copied from the Claude API version, just keeps listening.

The likely cause is a tool call waiting for approval. On the Claude API, the agent toolset's calls don't wait by default, so the old client never needed code for this. In Claude Managed Agents on Amazon Bedrock (beta), that toolset defaults to the `auto` permission policy, or to `always_ask` where `auto` isn't available, and both can make a call wait.

The client needs a branch that either responds to the confirmation request or interrupts the session. When several calls are waiting, it sends each confirmation in its own request. Until the client acts, the session waits with no time limit.